**Q: Our staff will approve the merchant agent's changes in our own admin screen. How do I wire that into `merchant_agent_sdk`?**

In `merchant_agent_sdk`, from Anthropic's commerce-agents repository, approvals are marks kept on the toolset that `make_options` returns. After a turn, `toolset.pending_host_approvals()` lists changes that are staged and carry no mark yet. When your operator approves one, mark it with `host_approve`, ask the agent to apply it, and remove the mark with `host_clear` once that turn returns:

```python
for change in toolset.pending_host_approvals():
    if operator_approved(change):                # your surface
        toolset.host_approve(change.change_id)   # then ask the agent to apply it
        ...
        toolset.host_clear(change.change_id)     # once that turn returns
```

`operator_approved` is a placeholder for your own approval screen.